Looking for the email of an Anthropic operator in the Claude Compliance API Activity Feed yields nothing. When Anthropic acts on an organization, for instance with internal tooling, operators are not identified individually by email, so `email_address` is `null` on every such record; the actor type is `anthropic_actor`. Background jobs are reported separately. If Anthropic's systems do automated processing with no user or customer credential involved, the record may name the process in a nullable `service` field, and its actor type is `system_actor`.